Rafael, a backend engineer at a gym chain, wants members to ask a chat window how crowded their branch is, with the answer coming from his live headcount function. Before coding, he wants the order of operations on a whiteboard.

Tool use with the Claude API follows five steps. First, send the user's message to Claude along with the tool schema, a JSON description of the function. Second, receive an assistant message with a text block and a tool use block. Third, extract the tool information and execute the actual function. Fourth, send the tool result back to Claude together with the complete conversation history. Fifth, receive Claude's final response.

At each step Rafael has to handle the message structure carefully so that Claude has the full context it needs to answer accurately.